**The sample access token for Claude Managed Agents has `expires_in` of 300, so the grant is also valid for five minutes, right?**

No, those are two different tokens. The 300 belongs to the access token that your authorization server returns. The workload authorization grant (beta, available by request) is the JWT that Anthropic sends to your token endpoint, and it expires at most 45 seconds after it's issued. The example grant has these timestamps:

```json
{
  "iat": 1796745600,
  "nbf": 1796745585,
  "exp": 1796745645
}
```

Here `exp` falls 45 seconds after the issue time `iat`, and the not-before time `nbf` falls 15 seconds ahead of it. Check that the current time is between `nbf` and `exp`. If you also check `iat`, allow a few seconds of clock skew.